**Matching digests, and still a drop or a 400**

A developer compares two Claude API requests after losing a `thinking` block: the diff is empty and the digests agree. The same situation can follow a 400. No client-side edit exists to fix, and the right step is passing the request id to Anthropic. In preserved thinking diagnostics, which normally label each kind of history edit, this is the case that carries no pattern.